**We're about to give our engineers Claude Code on a usage-based Claude Enterprise plan. I haven't touched any budget settings, but surely there's some built-in ceiling on spending?**

There isn't. On usage-based Claude Enterprise plans, spend isn't capped if no spend limits are set. A cap exists only when an administrator creates one.

You can set spend limits at three levels:

- for the organization
- for groups
- for individual members

Setting them is part of the admin steps for enabling Claude Code on a usage-based plan: first make sure each user who needs Claude Code has a seat type that includes it, then set the spend limits you want.